**Every `/add-dir <subdirectory>` failed, though the folders were fine**

On Claude Code versions earlier than v2.1.261, the message "couldn't be resolved to a real location" could appear for each subdirectory passed to `/add-dir`, even valid ones, and running the command again changed nothing. The cause was the location of the working directory: it sat on a `/net/<host>` automount. Claude Code intentionally doesn't resolve paths there, so the message appeared although the subdirectory itself had no problem.